**I was told every MCP proposal needs a conformance test before it can be finalized. Mine only recommends ways to harden implementations, and I can't see what I'd even test. Am I stuck?**

No, because the requirement does not cover every proposal. In the Model Context Protocol (MCP) process, three groups of Specification Enhancement Proposals (SEPs) are exempt from the conformance test requirement for reaching `final`:

- Process SEPs
- Informational SEPs
- Standards Track SEPs with no observable protocol behavior, such as documentation clarifications, schema annotations that do not change validation, and implementation-hardening recommendations

Your hardening recommendations fit the third group, provided that the SEP changes nothing observable in the protocol. A Standards Track SEP that does introduce or modify observable behavior needs a passing scenario and a `sep-NNNN.yaml` traceability file in the conformance repository.